**`app.sendMessage` in MCP app widgets**

`app.sendMessage({ role, content })` is a method of the `App` class in `@modelcontextprotocol/ext-apps`. It injects a visible message into the conversation; the message appears in chat and Claude responds to it. This is how a user's actions in an MCP app widget, an interactive UI rendered inline in chat, become conversation turns. Anthropic's `build-mcp-app` skill says to use `role: "user"`, since the widget speaks on the user's behalf.

```js
app.sendMessage({
  role: "user",
  content: [{ type: "text", text: "User selected order #1234" }],
});
```